A quality engineer keeps seeing the same sentence appended whenever she gets the link to the plant's live list of quality issues, and she asks why it repeats and what the page really holds.

That page is the Quality Register, one of the two live dashboards in the Claude for Manufacturing plugin. The plugin instructs that every run reporting the register's URL follows it with this exact warning:

*"Internal: it lists customer names and notification deadlines. Check who you share it with."*

The warning repeats because the register is an internal page that stays private until the user shares it. As for contents, the register carries the NCR (the nonconformance write-up) and the 8D report by reference only. It never carries the content of a redacted customer pack.